**Ticket triage: five design requests for the Claude button**

A product team filed five requests about the "Continue with Claude" button in its header. The button belongs to Claude Platform OAuth, a Beta Service that is prerelease, can change and might not be suitable for production use. Only two aspects of its look are open to change: its size, and whether it is light or dark.

**1. "Use our brand typeface." Declined.** The font is fixed.

**2. "Make the logo bigger than it is now, but not the words." Declined.** The logo's size compared with the words is fixed.

**3. "The header is dark, so make the button dark." Accepted.** Adding the class `claude-button-dark` beside `claude-button` applies these values:

```css
.claude-button-dark {
  --claude-button-fill: #141413;
  --claude-button-fill-hover: #262624;
  --claude-button-text: #FAF9F5;
  --claude-button-border: #73726C;
}
```

The team can't substitute its own colors.

**4. "Make the whole button larger." Accepted.** The edit goes on the line `font-size: 0.875rem`, and the size inside `font: 500 0.875rem/1.4286 ...` stays untouched. Height, padding, corner radius, logo and gap are written as `calc(Nem / 14)`, so they follow the new font size. The 1-pixel border and the focus outline keep their size.

**5. "Let the header's link style apply to it." Declined, with a fix.** The site's `.nav a` rule can override the button's styles, and the button then stops matching its specified picture, colors and sizes. The rule is rewritten to skip it:

```css
.nav a:not(.claude-button) {
  /* the header's own link styles */
}
```